**Claude Academy's reserve review use case: which tool does what**

Claude Academy's use case "Validate reserves and draft filing narrative with Claude for Excel" spreads an insurance reserve review over three Claude tools in sequence. The first stage is a conversation with Claude in Claude Cowork, where Claude validates the reserve workbook's formulas and compares the numbers with the prior period. Next comes Claude for Excel, where the flagged cells are fixed with the workbook open. Claude for Word is the last stage, used to draft the narrative for the state filing memo.